**Briefing: Shopify AI Toolkit**

Shopify AI Toolkit is a plugin from Shopify that appears in the plugin marketplace on claude.com. According to its listing, it provides 18 development skills for building on the Shopify platform. A skill here is one unit of capability within the plugin, and the 18 together span seven areas of Shopify work.

Two of those areas concern reference material. Documentation search is one, and API schema access is the other.

A third area is code validation, which the toolkit offers for two languages, GraphQL and Liquid.

Building and running stores accounts for three more. Hydrogen storefronts are covered, as are Polaris UI extensions. The plugin also handles store management via CLI, meaning through a command-line interface.

The last area is onboarding guidance, and the listing addresses it to two audiences: developers and merchants. The toolkit is therefore described as a set of development skills, but its onboarding material is not limited to people who write code.

In summary, Shopify makes the plugin, the claude.com plugin marketplace lists it, and it contains 18 skills that range from documentation search to store management from the command line.